**Q: To take a calling plan off a Zoom Phone user, I just send DELETE to the same URL I used to assign it, don't I?**

Not quite: the unassign path has an extra `{planType}` segment. The Zoom Phone API reference in the partner-built Zoom plugin (anthropics/knowledge-work-plugins) lists three calling plan operations for a user:

```
POST   /phone/users/{userId}/calling_plans              assignCallingPlan
PUT    /phone/users/{userId}/calling_plans              updateCallingPlan
DELETE /phone/users/{userId}/calling_plans/{planType}   unassignCallingPlan
```

Assigning a plan (`POST`, operation ID `assignCallingPlan`) and updating it (`PUT`, operation ID `updateCallingPlan`) share one path. Unassigning (`DELETE`, operation ID `unassignCallingPlan`) names the plan type in the URL. No `DELETE` is listed on the shorter `/phone/users/{userId}/calling_plans` path.